A web developer who wants a low-code start on a custom Zoom video session can use pre-built React components, which Zoom's Video SDK offers as the UI Toolkit. One who prefers to design the interface from scratch can instead build a custom UI on the SDK APIs. These are the two web UI options for the Zoom Video SDK listed by the partner-built Zoom plugin's `build-zoom-video-sdk-app` skill in Anthropic's knowledge-work-plugins repository.